**Single request, workflow, or agent on Claude Platform**

A single request, a workflow, and an agent are the three forms a feature built on Claude can take. A single request sends one call to Claude and uses the answer. A workflow runs several requests in an order that the developer's code sets. An agent picks its own steps. Moving to a bigger build often gets better results, but it also tends to cost more and keep customers waiting longer, so a developer picks the size of the build before writing the feature.